**Blocks kept by model in Claude API conversations**

Blocks kept by model refers to the thinking blocks from previous turns that a given Claude model retains in its context. A thinking block carries the reasoning that Claude did before an answer, and models don't share one retention rule. The difference shows up in billing. A retained block counts as input tokens at the length of the full thinking, while a block that the API strips or drops costs nothing. As one case, 3,000 thinking tokens from Claude Opus 5.5 come back as input on the next turn.